Update Deployment is the Claude API endpoint that modifies an existing Claude Managed Agents deployment, which is a configured instance of an agent. Its method and path are:

```
POST /v1/deployments/{deployment_id}
```

The path parameter `deployment_id` is a string holding the unique identifier of the deployment to update. The endpoint is in beta, and the example request carries the header `anthropic-beta: managed-agents-2026-04-01`. A successful call returns the updated deployment as a `BetaManagedAgentsDeployment` object.